A logging library that writes to stderr or to files is the recommended way to log from a Model Context Protocol (MCP) server written in C#. Both destinations keep log text off standard output (stdout). That matters for a STDIO-based server, meaning one that uses standard input/output as its transport, because stdout writes corrupt its JSON-RPC messages. HTTP-based servers don't have that problem with stdout.